**`/init`, `/doctor` and `/doctor prompt-audit` in Claude Code**

Three Claude Code commands help create and maintain `CLAUDE.md`, the instruction file loaded into every session.

- `/init` generates a starting version from the codebase. After that, the work consists mostly of removing lines.
- `/doctor` suggests cuts for anything Claude can already work out from the code.
- `/doctor prompt-audit` flags instructions that were written for older models, that point at files which no longer exist, or that contradict each other.